Searching the top-level system prompt of Anthropic's Python orchestration mode example for any word about the mode turns up nothing. The Claude API example reports the state of the mode (default fan-out to parallel subagents) solely in mid-conversation system messages, which need a supporting model and platform. The top-level prompt stays a plain general-purpose instruction, kept in the constant `SYSTEM_PROMPT`:

```python
SYSTEM_PROMPT = (
    "You are a helpful general-purpose agent. Answer the user's request directly."
)
```